**Q: Deel plugin for Claude: which tools deal with contracts?**

Deel's listing in the Claude marketplace includes these contract tools for the plugin:

- `create_a_new_contract`
- `create_contract_for_eor`
- `amend_contract`
- `get_contract_payment_dates`

Going by their names, two of them create contracts, with `create_contract_for_eor` covering the EOR (employer of record) case. `amend_contract` changes a contract, and `get_contract_payment_dates` retrieves a contract's payment dates. Managing contracts is one of the tasks that Deel's listing says you can do in natural language once Claude is connected to your Deel account.